Whether Claude Code verifies GitHub access ahead of a pull request ultrareview depends on the version. Current versions ask, before the cloud session is created, if your Claude account has a connected GitHub account and if that account can read the PR's repository, and they refuse with messages such as `Your connected GitHub account can't see <owner>/<repo>`. Neither question was asked before launch until Claude Code v2.1.248.